**Q: Personal deny rules, not shared, and I start Claude Code from different folders. Where do they go?**

Use `.claude/settings.local.json` at the repository root. `Read` deny rules placed there, under `permissions.deny`, apply only to you. Unlike the shared `.claude/settings.json`, which isn't inherited from parent directories, this local file loads in every CLI session inside the repository, whichever directory you start from.

Two caveats apply. First, there are cases where Claude Code doesn't use the repository root for this file, such as on Windows. Second, relative patterns like `Read(./**/vendor/**/*)` anchor at the session's current working directory, so since you start from subdirectories, write the rules as `//`-absolute paths such as `Read(//absolute/path/to/repo/**/vendor/**/*)`.